**`OTEL_EXPORTER_OTLP_ENDPOINT` and `OTEL_EXPORTER_OTLP_PROTOCOL` in Claude Code**

`OTEL_EXPORTER_OTLP_ENDPOINT` names the OTLP (OpenTelemetry protocol) collector to which Claude Code sends telemetry, and it applies to all signals. `http://localhost:4317` is an example value. Its companion, `OTEL_EXPORTER_OTLP_PROTOCOL`, also covers all signals and accepts `grpc`, `http/json` or `http/protobuf`. One exception: terminal sessions that export to a collector set in the Enterprise Admin Console don't follow these endpoint and protocol variables.

```bash
export OTEL_EXPORTER_OTLP_PROTOCOL=grpc
export OTEL_EXPORTER_OTLP_ENDPOINT=http://localhost:4317
```